**So my partner wants to text my Claude Code assistant through iMessage too. How do I let them in, and do I use their number or their email?**

Either kind works. The iMessage channel plugin for Claude Code identifies senders by a handle, which is a phone number or an email address. You add the handle to the allowlist, the list of senders who are let through, with `/imessage:access allow <handle>`:

```
/imessage:access allow +15551234567
/imessage:access allow someone@icloud.com
```

Both values above are samples that show the format, so substitute your partner's real number or address. If a friend or a couple of other people should have access as well, run the command for each handle and stay on the `allowlist` policy.